`batch_key` is the argument that makes veloVI's RNA velocity batch-aware, according to the veloVI reference in the scvi-tools skill of Anthropic's bio-research plugin. For multi-batch data, `batch_key="batch"` is added to the `scvi.model.VELOVI.setup_anndata` call next to the spliced and unspliced layer names, which includes batch in the model. The model is then created from the AnnData and trained with a plain `model.train()`.

```python
scvi.model.VELOVI.setup_anndata(
    adata,
    spliced_layer="spliced",
    unspliced_layer="unspliced",
    batch_key="batch"
)

model = scvi.model.VELOVI(adata)
model.train()
```